The `<user_query>` tag in the AcmeBot role prompting example marks off the end user's question inside the user turn sent to Claude. A placeholder, `{{USER_QUERY}}`, stands for that question:

```text
Here is the user query for you to respond to:
<user_query>
{{USER_QUERY}}
</user_query>

Your rules for interaction are:
```

After the tagged query, the same turn lists the rules for interaction and then the scenario guidelines. The role itself, AcmeBot as the enterprise-grade AI assistant for AcmeTechCo, is defined in the system prompt.